**How to accumulate Claude tool input by hand with the Anthropic Python SDK**

When a Claude SDK offers an accumulator helper, it joins streamed tool input for you. Write the loop yourself if your SDK lacks such a helper or if you want full control over assembly. The Python code below does so for a tool with fine-grained tool streaming enabled through `eager_input_streaming`, which sends input fragments with no server-side buffering or JSON validation.

```python
import json
import anthropic

client = anthropic.Anthropic()

tool_inputs: dict[int, str] = {}  # index -> accumulated JSON string

with client.messages.stream(
    model="claude-opus-5-6",
    max_tokens=1024,
    tools=[
        {
            "name": "get_weather",
            "description": "Get current weather for a city",
            "eager_input_streaming": True,
            "input_schema": {
                "type": "object",
                "properties": {"city": {"type": "string"}},
                "required": ["city"],
            },
        }
    ],
    messages=[{"role": "user", "content": "Weather in Paris?"}],
) as stream:
    for event in stream:
        match event.type:
            case "content_block_start" if event.content_block.type == "tool_use":
                tool_inputs[event.index] = ""
            case "content_block_delta" if event.delta.type == "input_json_delta":
                tool_inputs[event.index] += event.delta.partial_json
            case "content_block_stop" if event.index in tool_inputs:
                raw_input = tool_inputs[event.index]
                try:
                    parsed = json.loads(raw_input)
                except json.JSONDecodeError:
                    print(f"Invalid tool input: {raw_input}")
                else:
                    print(f"Tool input: {parsed}")
```

The dictionary stores one string per `event.index`. The first case creates an empty entry when a `tool_use` block opens, the second appends each `partial_json` fragment, and the third parses once a tracked block closes.

Keep the `try`/`except` around `json.loads`, since the accumulated text carries no guarantee of being valid JSON. Look at the response's stop reason as well. A value of `max_tokens` can mean generation ended in the middle of a parameter, and you then choose between sending the request again with a larger `max_tokens` and repairing the partial input.